**"Run validator → fix errors → repeat" in Agent Skills**

"Run validator → fix errors → repeat" is the common feedback-loop pattern for Agent Skills on Claude Platform. A Skill is a set of instructions in a `SKILL.md` file that Claude reads when the Skill becomes relevant. Under this pattern, the instructions tell Claude to check its work against a validator, correct whatever the check reports, and then check again. Claude moves to the next step only after validation passes. The validator can be a script or a reference document. Using the loop greatly improves output quality, and it surfaces errors early.